A stretch with no Stable updates, not even urgent ones that may carry security fixes, follows when a user leaves the roughly daily update track in Claude's Mac or Windows app. The app never steps down to an older version, so it waits for a Stable release newer than the one installed. Any Latest update already downloaded goes in at the next restart regardless. Reinstalling is the wrong shortcut, since it can endanger locally stored data, particularly on Windows. All of this results from changing the Claude Desktop release channel from Latest to Stable.